Beyond its subcommands, the `claude-api` Agent Skill carries core Messages API reference. SDK docs for the project's language cover installation, quick start, common patterns, and error handling. Tool use guidance pairs function-calling concepts with language-specific examples, including the beta tool runner where available. Streaming material details chat UIs and incremental display. The skill also lists current model IDs, context window sizes, and pricing, and explains how to avoid frequent integration mistakes.